`user.interrupt` stops the agent while it runs in a Claude Managed Agents (beta) session, and it does not end any workflow run. The threads of a workflow run are archived by the server itself. You can identify them from `session.thread_created`: its `workflow_run_id` field holds the run's ID for a workflow run's thread and is `null` for every other thread.